**Replying to critical reviews with review-reputation**

The review-reputation skill in Anthropic's Small Business plugin tells Claude not to argue in a public reply to a critical review. The reply should correct one factual point, offer a real contact route, and stop, all in under 60 words. According to the skill, the true audience is the next customer reading the exchange, and even a correct, well-evidenced rebuttal loses that reader.